On her first week in a university communications office, Leila hears that the team organizes material in Box hubs and tracks tasks in Box. She wants to know whether Claude can show her those hubs and tasks, and which Box account it is working under.

The Box connector for Claude includes tools for each question. Three deal with hubs: `list_hubs` lists them, `get_hub_details` retrieves the details of a hub, and `get_hub_items` retrieves the items in it. For tasks, the connector has `list_tasks`. The identity question matches `who_am_i`. What Leila can reach through these tools follows her existing Box permissions and the governance controls in place, and her administrators manage which of the tools are available.